The SDK clients for Claude Models on Google Cloud (Anthropic managed), such as `AnthropicGoogleCloud` in Python and TypeScript, are in beta. Developers should use the latest release of each SDK. The newest major versions of the SDKs send API version `2026-10-21`, and that API version rejects some requests that older code sends, so existing code may need changes.